A product analyst at a weather-app company wants two charts on one wall display: how widely staff have taken up Claude Enterprise, and how many tokens the company burns through at what cost. The developer sees two different reporting APIs and starts drafting requests for two keys.

A single scope serves both. An Enterprise Admin API key with `read:analytics` reads engagement, adoption, cost, and usage reports through the Claude Enterprise Analytics API, and token usage and cost reports through the Usage and Cost Analytics API. The adoption chart draws on the first and the token chart on the second, with the same key.

The primary owner has to select `read:analytics`, as an organization owner can choose only Compliance API scopes. An existing audit key holding only `read:org_audit` won't work for the display, because that scope doesn't cover the analytics APIs.